**A clean ID for the next command**

After creating a resource through the Claude API, a script usually needs its ID with no quotation marks attached. In the `ant` CLI, `--transform id` narrows the response to that field and `--raw-output` removes the quotes, leaving text that command substitution can store.

```bash
AGENT_ID=$(ant beta:agents create \
  --name "My Agent" \
  --model '{id: claude-opus-5-6}' \
  --transform id --raw-output)
```

Agents are in beta, which explains the `beta:` prefix. Anyone who knows `jq -r` will recognize the unquoting. Don't substitute the similarly named `--format raw`, which does a different job.